Before scheduling a new nightly job, a yacht charter company's developer wants to trace a few known cases by hand and see each land in a different branch.

The daily Security posture check for the Claude Compliance API has a worked first run comparing stored Activity Feed activities with Security posture endpoint results:

| Control | Stored | Response | Outcome |
| --- | --- | --- | --- |
| `directory_sync_enabled` | `attested`, `accepted_risk`, created at `2026-10-20T15:04:00.220114Z` | `failed_check_accepted_risk`, `in_force`, same `attested_at` | Row 1: Match |
| `allowed_invite_domains` | Nothing | `descriptive`, `attestation` `null` | Rule S4: set aside |
| `oauth_conditional_access` | Nothing | `attestation` with `state` `review_due` | Row 10: Look into |

Row numbers refer to the check's decision table, and S4 skips `descriptive`, `not_applicable`, and `not_evaluated` entries. For the third control, store a placeholder (a stand-in for the missing activity) at once with no review, because this is the first run.